**In what order should I debug a failed "add connector" through an MCP tunnel?**

*Claude Enterprise. I keep poking at random things. Is there a sequence?*

Follow the request's path, which also works when the connector adds but shows no tools:

1. Confirm the tunnel client is connected. **Ready** on the tunnel's page doesn't show that.
2. Confirm the connector's organization lists the tunnel under **Tunnels**.
3. Confirm the tunnel has a certificate.
4. Confirm the connector URL's subdomain matches a route in each install.
5. Confirm the URL includes your MCP server's path, such as `/mcp`.

For a research preview tunnel, these steps apply only on release 3.0.0 or later.